**Q: Can I write colors CSS-style in `pptxgenjs`, like `"#FF0000"`, or add two hex digits for alpha?**

Neither is safe. Anthropic's `pptx` skill (anthropics/skills) states that `pptxgenjs` hex colors must never have a `#` and never have 8 digits. The correct form is:

```js
color: "FF0000"
```

Both `"#FF0000"` and alpha baked into the hex, as in `"00000020"`, corrupt the file.

Translucency has its own options, and the right one depends on what you are styling. Fills and images take `transparency: 0-100`, while shadows take `opacity: 0.0-1.0`. Each is silently ignored on the other, so `opacity` on a fill or `transparency` on a shadow does nothing and gives no error.